**Give me a checklist for a frozen session**

*On call tonight for self-hosted Claude Managed Agents. If a session just sits there mid-task, what do I look at?*

Two things can cause that stall.

1. **No worker is polling the session's environment.** A worker is the process that runs tools such as `bash`. When none is polling, the session raises no error, and Claude goes on replying until it makes a call that needs a worker. The session waits at that first call and continues once a worker runs it.
2. **The session's memory stores failed to mount.** This also leaves a session stalled.

Because the missing-worker case is silent, neither an absence of errors nor recent replies from Claude will rule it out. Check the polling directly.